Whether an environment is cloud or self-hosted is expressed, in the Anthropic Terraform provider, inside the `config` attribute of the `anthropic_beta_environment` resource. Network policy and package installation settings belong to the cloud type, at the paths `config.cloud.networking` and `config.cloud.packages`. The other type, `config.self_hosted`, has nothing nested under it in the documented schema. Neither `cloud` nor `self_hosted` is a required attribute.